If an application sends requests to `claude-mythos-5-2`, `claude-mythos-5-1`, `claude-mythos-5`, `claude-fable-5-2`, `claude-fable-5-1` or `claude-fable-5`, its declined requests are charged according to timing and refusal category. The same goes for `claude-opus-5-6`, `claude-opus-5-5`, `claude-opus-5`, `claude-sonnet-5-6`, `claude-sonnet-5-5` and `claude-haiku-5-5`. These twelve IDs, three each for Mythos, Fable and Opus, two for Sonnet and one for Haiku, are the models that Claude Platform lists as supported for refusals and fallback pricing.